Microsoft Foundry (hosted on Azure) offers interleaved thinking through the Messages API, with available status, on seven models: Claude Opus 5.5, Claude Opus 5, Claude Opus 4.8, Claude Sonnet 5.6, Claude Sonnet 5.5, Claude Sonnet 5 and Claude Haiku 5.5. Interleaved thinking lets Claude reason about a tool's result before it makes another call or answers. The Messages API turns it on by default as part of adaptive thinking.